Anthropic's August 6, 2026, article "Millennium and Anthropic are building a digital risk analyst with Claude" places the project in a longer history. It says investment firms have spent decades using technology to improve how they measure risk. Over that period, in the article's account, they moved from traditional assessments to more complex real-time scenario analysis.